**Which Microsoft URL and grant type does an AKS pod use before it talks to Claude?**

For Workload Identity Federation through Microsoft Entra on Azure Kubernetes Service (AKS), the pod uses a federated `client_credentials` grant against your tenant's token endpoint:

```
https://login.microsoftonline.com/<TENANT_ID>/oauth2/v2.0/token
```

What it redeems there is the Kubernetes-projected service account token, read from the file path stored in `AZURE_FEDERATED_TOKEN_FILE`. Entra answers with its own access token, and that completes hop one. For hop two, hand the Entra-issued access token to the Anthropic SDK as the identity token (in Python, through `identity_token_provider`). The SDK exchanges it at Anthropic's `POST /v1/oauth/token` for a short-lived Anthropic access token and uses that to call the Claude API.